The warranty team at an appliance maker wants the in-house claims helper available to Claude in its Slack channel. The request ticket gives only a friendly name, "claims helper," and the developer handling it has nothing to put in her request.

Adding a plugin to a Claude Tag Bundle, which gives Claude tools in Slack, takes the plugin's ID, a string starting with `plugin_`. Since her own organization published this one, she lists plugins with the Plugins API, filtered by `owner_type=organization`, and takes the `id` of the right plugin. That lookup needs the `read:plugins` scope on her Enterprise Admin API key.

The ID doesn't guarantee success. The Claude Tag API, in beta and available to Claude Enterprise organizations only, refuses to add any plugin that doesn't meet the conditions for adding plugins.